A startup founder is about to share product know-how with a larger company, whose agreement lets its staff use whatever they retain from the discussions. Such a term is a residuals clause. The standard position of the `/triage-nda` skill, from the Legal plugin in Anthropic's knowledge-work-plugins repository, is to resist residuals clauses in non-disclosure agreements. Its reason is that a clause that is too broad effectively grants a license to use the disclosing party's confidential information for any purpose.

If the clause is required, the skill sets three limits. It covers only general ideas, concepts, know-how, or techniques retained in the unaided memory of individuals who had authorized access. It explicitly excludes trade secrets and patentable information. It grants no intellectual property (IP) license. The founder should have a qualified legal professional review the wording before relying on it.